**Search and reference chats** is the Claude setting that also governs whether Claude Duet, the research preview of Claude you message like a person, searches your past chats for context. Claude Duet uses the same setting that Claude does. Turning it off stops Claude Duet from searching earlier chats. You'll find it in **Settings > Your Claude**, or in **Settings > Memory** if you have the older Settings layout.